A fellowship application is due soon, and a postdoc in cancer genomics has a folder of planning documents but no idea which one feeds which part of the proposal. She produced them with the scientific-problem-selection skill in Anthropic's bio-research plugin. Its complete workflow, Skill 9 (the Meta-Framework), assigns those outputs to the parts of grant and fellowship applications.

She starts with the Integrated Plan from Skill 8, the 4-6 page document that pulls the earlier steps into one narrative. Her specific aims come from Ideation (Skill 1). Risk mitigation is shown using the Risk Assessment (Skill 2), and impact is demonstrated using the Impact Assessment (Skill 3). The timeline is drawn from the Decision Tree (Skill 5), which maps the project's major branch points and the criteria for each decision.